**Adding a template to the claim-chart element library**

The element template library of the claim-chart skill, in Anthropic's claude-for-legal repository, is not exhaustive and sets three steps for a new cause of action or defense. First, map the elements from the controlling pattern instruction, statute or Restatement. Second, add the template to the library with a citation if it is likely to recur across matters. Third, note the jurisdiction caveat by saying where the elements vary and giving one representative alternative formulation.